A platform engineer serves configuration to his company's third-party (3P) deployment of Claude Desktop and had set a custom grace period before users are forced to restart. After an update, the apps ignore his value even though he changed nothing.

The cause is a breaking change in Claude Desktop v1.46388.1, released 2026-09-04. In served configuration, the key moved from `bootstrap.relaunchEnforcementHours` to `lifecycle.relaunchEnforcementHours`. That release no longer reads the old path, so he has to move the value under `lifecycle`.

Older installs matter too: earlier versions do not read the new path, so devices that have not updated will not see a value placed under `lifecycle`. The move concerns that nested path only. In the flat format and in device management, the key name `relaunchEnforcementHours` is unchanged.